**Removing a Zoom Docs collaborator or changing a role**

When one collaborator on a Zoom Docs file needs a different role, or needs to be taken off the file, the request targets a path ending in that collaborator's ID. PATCH changes the role, and DELETE removes the collaborator:

```
PATCH https://api.zoom.us/v2/docs/files/{fileId}/collaborators/{collaboratorId}
DELETE https://api.zoom.us/v2/docs/files/{fileId}/collaborators/{collaboratorId}
```

The Zoom Docs API inventory in the Zoom plugin of Anthropic's knowledge-work-plugins repository names the role change `ModifyCollaboratorRole` and the removal `RemoveACollaborator`.